**How to use Anthropic's effort results in a spending forecast**

A finance partner asks how much a Claude Fable 5 research pipeline would save at a lower effort level. Effort is the Claude Platform setting that exchanges cost for intelligence on each request. These steps turn Anthropic's published measurements into a forecast you can defend.

1. **Quote the `medium` result with its scope.** On four benchmarks (WideSearch, DeepWideSearch, BrowseComp and GDPval), Claude Fable 5 at `medium` equaled the default effort's accuracy while costing about 70% to 87% as much. The default bought nothing measurable over `medium` on any of them. If a task costs you $1.00 at the default, that range suggests roughly $0.70 to $0.87.

2. **Show `low` as a trade.** On those same benchmarks, Claude Fable 5 at `low` took a third to a half off the cost per task and lost 1 to 3 points. Put the lost points in the same row as the saving.

3. **Name the origin of the numbers.** They come from the "Optimizing for cost and intelligence" guide, whose measurements are Anthropic-internal benchmark runs except where a reference says otherwise. Costs are USD at the list prices in effect when each benchmark ran, unless noted.

4. **Mark the forecast as provisional.** Many of the guide's benchmarks are public, and models might have met their tasks during training. That exposure can lift scores and shift costs, and by unequal amounts across models and settings.

5. **Replace the estimate with your own measurement.** Run a sample of the pipeline's real tasks at `low`, `medium` and the default, then report accuracy and cost per task for each. Anthropic's comparisons are a guide to confirm on your own tasks.